While Claude Code's `sandbox.network.allowLocalBinding` is `false`, its default value, sandboxed commands on macOS can't listen on a port and can't connect directly to servers on localhost. The key matters only on macOS. On Linux and WSL2 it has no effect, because each sandboxed command there has its own loopback interface.